Last year's price list for a tool-rental shop is still among the files its chat assistant can reference. The developer has been hiding it behind an "ignore" flag in the app, yet the outdated PDF remains stored.

The Claude Files API removes a file from your workspace with a delete operation. The Python SDK call needs only the file's ID:

```python
client.files.delete(file_id)
```

Check the ID first, because a deleted file cannot be recovered. It becomes inaccessible through the API shortly after deletion, though it may persist in active Messages API calls and their associated tool uses. Deletion is also half of the update routine: uploaded files can't be modified or renamed, so the shop uploads the new price list as a new file and then deletes the old one.